**Q: `output_format` takes a single class, but my response has three sub-objects. Does that mean three separate calls to Claude?**

One call covers it. The Pydantic model you give to `client.messages.parse` in the Anthropic Python SDK can use other `BaseModel` classes as field types, so a single top-level class describes the whole structure:

```python
from pydantic import BaseModel

class Payload(BaseModel):
    message: str

class APIError(BaseModel):
    code: str
    detail: str

class Metadata(BaseModel):
    request_id: str

class APIResponse(BaseModel):
    status: str
    data: Payload
    errors: list[APIError] | None = None
    metadata: Metadata
```

Only `APIResponse` is passed, as `output_format=APIResponse`. The classes `Payload`, `APIError`, and `Metadata` are nested inside it. Structured outputs, the feature that makes Claude's response follow a JSON schema sent with the request, then apply to the full nested shape on a supported model such as `claude-opus-5-6`.